**`fork_session()` in the Claude Agent SDK**

`fork_session()` copies a stored session's transcript into a new file and gives the copy freshly remapped message IDs. The original session is left untouched. Available in the Python `claude-agent-sdk` package from v0.1.51, it is the primitive behind "try a different approach" features, in which a user holds on to the original thread and receives a second one for experiments.

```python
from claude_agent_sdk import fork_session

fork = fork_session(session_id, directory="/path/to/project")
```